An IT administrator maintains a few one-click email tasks for colleagues. When a search or AI call fails, his draft code lets the exception escape, with no record of how far it got and no readable explanation.

The example action handlers in the email-agent demo (anthropics/claude-agent-sdk-demos) follow one pattern for this. An action is a chat button backed by a TypeScript handler that returns an `ActionResult`. The handlers put their work inside try/catch and record progress with `context.log(message)`. On failure they log with `"error"` as the second argument and return `success: false` with `error.message` in the text, instead of rethrowing:

```typescript
try {
  const emails = await context.emailAPI.searchWithGmailQuery(query);
  context.log(`Found ${emails.length} support emails`);
  // remaining work and success result
} catch (error) {
  context.log(`Failed to label urgent support emails: ${error}`, "error");
  return {
    success: false,
    message: `Failed to label urgent emails: ${error.message}`
  };
}
```